**Path boundary on an inputs review page**

The inputs review page, the custom page that shows every eval input to the user in the `claude-api` skill's eval tooling, has its own boundary for paths found in the data. Such a path, for example an id or a `ref`, must resolve inside the directory the inputs came from, where other custom pages use the flow directory. The remaining conditions are unchanged: the target is a regular file, with no symlink, no `..`, no absolute path and no URL.